A workload still running as the Compute Engine default service account is not ready to federate to the Claude API. It should first be given a user-managed Google service account. Whoever connects it also has to be allowed to create three kinds of resource in the Claude Console for their Anthropic organization: service accounts, federation issuers, and federation rules. These requirements belong to the prerequisites of Workload Identity Federation (WIF) with Google Cloud, Anthropic's way of accepting Google-signed identity tokens.